mcp-server-fhir, the experimental SMART-on-FHIR server in anthropics/healthcare, has three auth/session tools, and each one always prompts before it runs:

```
connect({base_url?, client_id?, bearer_token?, scope?})
connect_complete({callback_url})
disconnect()
```

All four arguments to `connect` are optional, as the question marks show. `connect_complete` takes a single `callback_url`, and `disconnect` takes no arguments.